**Q: One of my tool's arguments is a list of allowed values. How do I pick several when calling it from the MCP Inspector TUI?**

Press Enter on the tool, and the MCP Inspector's terminal interface opens a form built from its input schema. An argument with `type: "array"` and `items.enum` becomes a multi-select, for example:

```json
{
  "type": "array",
  "items": { "enum": ["red", "green", "blue"] },
  "minItems": 1,
  "maxItems": 2
}
```

Press Enter to open the field, move with Up and Down, toggle each value with Space, and press Enter again to save. The argument's `minItems` and `maxItems` are shown while you edit, and the TUI checks them before the call is sent.